**Q: Our Claude Desktop profile only has app-behavior keys, and everything else comes from the Enterprise Admin Console. Adding one more lockdown key is harmless, surely?**

It isn't. On a device that uses the admin console, adding `forceLoginOrgUUID`, `deploymentMode` or `disableDeploymentModeChooser` to a managed profile that sets only app-behavior keys changes which settings apply.

The deployment keys have the largest effect. With `deploymentMode` set to `3p` or `1p`, or with `disableDeploymentModeChooser` set to `true`, the profile becomes the device's whole configuration and the device stops using the admin console. In a setup like yours, where the console supplies the rest of the settings, those settings would no longer apply to the device.